**Straight copies vs. custom-built images: do the Helm values differ?**

*Today we mirror the Claude Enterprise MCP tunnel stack's images unchanged. Next quarter we'll build our own to add a forward proxy's CA.*

They differ by one key, `digest`.

| Images | Set under `gateway.image` and `tunnel.client.image` |
| --- | --- |
| Plain copies in your registry | `repository` only |
| Built for a forward proxy | `repository` and `digest` |

For plain copies, setting nothing but `repository` lets the chart's own digests apply. To pull from your registry, also list your pull Secret under `imagePullSecrets`. After you switch to custom builds, an upgrade keeps the digests that you pinned, so build on the new release and pin again before each upgrade.